An agent with web tools enabled can still get nothing back from them in Claude Managed Agents (beta), and the environment is the place to look. Under `limited` networking, a setting such as the Python one below names no hosts, so searches produce no results and fetches produce no pages. Web search and web fetch run outside the sandbox, yet one list still governs them. The remedy is to put the hosts the agent needs in `allowed_hosts`.

```python
"networking": {"type": "limited", "allow_package_managers": True}
```